To speed up a data request, a user can name the tables involved, if they know them. Stating the time range, segment or metric of interest is also recommended wherever that is possible. A complex question may not be handled in one query, since Claude may split it into several. These are usage tips that accompany `/analyze`, the question-answering skill in Anthropic's Data Analyst plugin.